Truncated replies looked like junk to the developer of a grant-writing assistant, so the history code skips any Claude reply that hit the length limit or came back blank. Ever since, conversations with a slow funder-database search fail now and then with `each tool_use must have a single result`.

The search uses async tools on the Messages API, where one call can receive several results, provided that a response from Claude lies between each two. Omitting a response that was empty or that `max_tokens` cut off can put two results of the call side by side in `messages`. The repair depends on the older one. For a first running result, keep a newer final result alone, or remove a newer running one and send its output after Claude's next response. For a progress update, merge both under the newer `status`. After a final result, drop the newer one.